**Someone mentioned a Claude plugin called Gen Sage. Am I right that it's meant for keeping AI agents safe, and has Anthropic verified it?**

Yes on both counts. Gen Sage is a plugin in the Claude marketplace, with its listing at claude.com/marketplace/plugins/gen-sage, and that listing carries the "Anthropic verified" label. The listing sums up the plugin's purpose as "Safety for Agents" and says that Gen Sage provides Agent Detection & Response for AI agents. Agent Detection & Response is abbreviated ADR, so that is the term to look for when you read about the plugin. The description in full reads: "Safety for Agents - Agent Detection & Response (ADR) for AI agents".